**Q: Our Claude API integration rewrites earlier turns and changes the tool list mid-conversation. I suspect we're invalidating preserved thinking blocks. Is there tooling to find out how bad it is?**

Yes. In Claude Code v2.1.282 or later, the bundled `/claude-api` skill has a subcommand for this. Type it at the Claude Code prompt:

```text
/claude-api preserved-thinking-migration
```

It looks at three kinds of edits that your integration makes: to earlier turns, to its system prompt and to its tool list. It finds the ones that invalidate preserved thinking blocks and measures how much reasoning each one drops. Fixes are then proposed one at a time, and it re-measures after each change.